**Why your computer has to stay awake for some recurring Claude Cowork work**

Claude can get to a folder stored on your computer when the machine is powered on, awake and running the Claude desktop app. That matters for work that starts on a timetable, for example a weekday morning job that saves a customer incident review into a local folder. Keep all three conditions in place whenever a Claude Cowork scheduled task depends on files in a folder on your computer.